**About 29 seconds for a four-request batch**

Roughly 29 seconds passed between creation (00:23:58 UTC) and completion (00:24:27 UTC) for a batch holding a simple question, an image analysis, a system-prompt request and a multi-turn conversation. Six status checks through `client.beta.messages.batches.retrieve()` in the Anthropic Python SDK showed `in_progress` before one showed `ended`. The figure is one observed run and promises nothing about other batches. It comes from the Claude Cookbook's October 8, 2024 tutorial on the Message Batches API.